A coding tutor that adjusts to different learning styles is one kind of app a user can make by describing the idea to Claude. A creative writing assistant and a personalized storytelling app are two more. Anthropic suggested all three as starting points when it announced AI-powered artifacts, its interactive apps built through conversation, on June 25, 2025.